To give workflows a researcher agent while turning delegation off, a Claude Managed Agents agent in the Anthropic Terraform provider lists the researcher in one setting and disables the other:

```hcl
multiagent = {
  multiagent_20261001 = {
    subagents = { disabled = {} }
    workflows = {
      enabled = {
        predefined_agents = [
          { agent = { id = anthropic_beta_agent.researcher.id, version = anthropic_beta_agent.researcher.version } }
        ]
      }
    }
  }
}
```

The list of agents that a workflow can use is `workflows.enabled.predefined_agents`. Its counterpart for agents that the agent can delegate to is `subagents.enabled.predefined_agents`, which takes the same shape.